Committing a Microsoft Foundry key to a repository, or posting it in public, lets whoever reads it call Claude through your Foundry resource, so do neither. The key in question is copied from the **Key** field on the Claude deployment's **Details** tab. When you send raw HTTP requests to Claude in Microsoft Foundry, it travels in a header, and you can pick between `api-key` and `x-api-key`.